When a gentle instruction leaves Claude's reasoning unchanged, the fix is blunter wording, because these instructions depend on the precise words used. A line like `Answer directly without deliberating.` has a cost, though: tasks that need reasoning can get lower-quality answers. On Claude Sonnet 5.6, requesting a direct answer can cause mistakes in multistep calculations, and on Claude Haiku 5.5, Claude Sonnet 5.5 and Claude Fable 5.2 prompts don't reliably cut thinking. These cautions concern steering adaptive thinking from the prompt on Claude Platform.